**The `api_url` field in Zoom OAuth token responses**

`api_url` is a field in the Zoom OAuth token response that indicates the user's data region. The Zoom Plugin's API Architecture reference shows it like this:

```json
{
  "access_token": "eyJ...",
  "api_url": "https://api-eu.zoom.us"
}
```

Appending `/v2/` to the value produces the regional base URL for the Zoom REST API, used for data residency compliance. The reference stresses that regional URLs are not required: the global URL `https://api.zoom.us` always works, whatever the user's region.